The Verification Portal (portal.anthropic.com) presents three choices that are hard or impossible to reverse while a company sets up to offer Enterprise Frontier Safeguards (EFS) on Claude Platform:

- **Customer use:** the company can't switch back from it on its own.
- **Internal organization:** the link made in the EFS card's setup steps can't be undone.
- **PHI:** confirming that an organization doesn't process protected health information rules out HIPAA readiness for that organization.